**Q: I assumed that an MCP server pushes change notifications to every connected client automatically. Mine gets nothing on protocol version 2026-07-28. What am I missing?**

Your client has to ask for them. In Model Context Protocol (MCP) version `2026-07-28`, change notifications are opt-in, so being connected to a server isn't enough.

The client opens a long-lived `subscriptions/listen` stream and names the notification types that it wants to receive. The server then delivers matching notifications on that stream.

Tool list changes are one example. If the server advertises the capability `"tools": {"listChanged": true}`, it can honor a `toolsListChanged` filter in `subscriptions/listen`. A client that requests this filter receives `notifications/tools/list_changed` whenever the tool list changes.